**One scan, two models, two scale factors**

A 1075x1520 scan stays at full size when the Claude API request uses Claude 4.7 or a later model, since its 2145 visual tokens fit within 4784. Any other model, capped at 1568 tokens, processes the same scan at 924x1307. An application that calls both kinds of model but hard-codes one set of limits will enlarge coordinates that needed no change, or leave alone ones that did, silently in both cases. The fix is to select the resolution tier, high-resolution or standard, from the model actually called.